In a travel itinerary planner, the developer assembles a fresh list of messages for every request by hand: the traveler's question, the latest reply, and the latest tool output. By the third round, the earlier hotel lookup is no longer part of what gets sent.

The better pattern for an agentic loop on the Claude API, where tools are run repeatedly until Claude finishes, is one running `messages` list. Create it once with the user's request and append to it from then on. Every request then carries the complete prior context.

In the Anthropic Python SDK:

```python
messages = [{"role": "user", "content": "Plan two nights in Lisbon."}]

# on each loop iteration, after running the tools
messages.append({"role": "assistant", "content": response.content})
messages.append({"role": "user", "content": tool_results})
```

Here `tool_results` is the list of `tool_result` blocks holding the tool outputs. Pass the same list as `messages=messages` on each `client.messages.create` call.